**Worked example: laying out a three-variant hillclimb**

Suppose a team uses the eval workflow in the Claude API skill to hillclimb an app, meaning that each round changes the app and scores the new variant. They have a baseline and two later variants, and want a results page separate from `report.html`. Their cases carry a first tag of either "billing" or "shipping". All figures below are illustrative.

The build script starts with three variant rows. Each holds the one-line change, the held-out score with its interval, the train score, and the guardrail and cost columns from the hillclimb status table. The best variant, read from `_state.json`, is marked.

Next comes the case table, one row per case with three scores across it and a mark on each rise or fall. The team groups rows by `tags[0]`, giving a billing block and a shipping block with a mean each. A sortable table was the other option. Per-case scores come from `trajectory/scores.tsv`, which the report builder writes.

Consider one case under the second variant. It ran four reps, or repeated attempts. Two finished with status ok and scored 1.0 and 0.5, one errored, and one was truncated. The case mean covers the two ok reps, so it is 0.75. The errored attempt and the truncated attempt are counted beside the mean. Averaging them in as zeros would have produced 0.375, which the page must not report.

That 0.75 cell links to its trace file, as does every cell for which a trace exists. For each of the two rounds, the page also prints the opening line of the round's `change.md` along with its diff.